**Add a Telemetry Destination Workspace on Google Cloud (Anthropic managed)**

Add a Telemetry Destination Workspace, on Google Cloud (Anthropic managed), puts one workspace on a telemetry destination's list through an empty POST to `claude.googleapis.com`. The URL names the Google Cloud project, then `locations/global/claudeOrganization/invoke`, then the `/v1/organizations/...` path. Authorization is a Bearer token printed by the gcloud command line.

```bash
curl https://claude.googleapis.com/v1/projects/$ANTHROPIC_GOOGLE_CLOUD_PROJECT/locations/global/claudeOrganization/invoke/v1/organizations/telemetry_destinations/$DESTINATION_ID/workspaces/$WORKSPACE_ID \
    -X POST \
    -H 'Content-Length: 0' \
    -H 'anthropic-version: 2026-10-21' \
    -H "Authorization: Bearer $(gcloud auth application-default print-access-token)"
```